**`stop_sequences=["</summary>"]` for clean summaries**

`stop_sequences=["</summary>"]` is an argument that the Claude Cookbook guide "Summarization with Claude" (August 7, 2024) passes to `client.messages.create` in Python. The prompt asks Claude to wrap its summary in `<summary></summary>` tags, and the stop sequence trims the closing tag. A string split on the reply text from the guide's `get_text` helper then drops everything up to and including the opening tag.

```python
response = client.messages.create(
    model="claude-sonnet-5-5",
    max_tokens=8192,
    messages=[{"role": "user", "content": prompt}],
    stop_sequences=["</summary>"],
)
return get_text(response).split("<summary>", 1)[-1].strip()
```